**Web Search or Research for career planning in Claude?**

*I'm building a career plan with Claude and I see both Web Search and Research mentioned. Aren't they the same thing? Which one do I pick?*

They are separate features suited to different depths of question. Web Search is the one for quick, specific answers that ground your plan, such as a fact about a company you want to apply to. Research is the one to enable when you want more in-depth analysis, and it returns a thorough report with source citations.

A practical split for a student targeting product manager roles: check a single company detail with Web Search, and switch on Research for a deep look at the role. If you have the new Claude experience, there is no web search toggle, and Claude searches the web when it helps.